The `multiagent_20261001` type in Claude Managed Agents (beta) has dynamic workflows switched on by default. A workflow run handles work made of many pieces better than a roster of subagents does. The recommended setup keeps workflows on and uses the coordinator's `system` prompt to say which tasks start a run, unless the user has ruled out workflows or asked to keep the agent's cost down. With workflows on, the session should have a budget. In the Python SDK:

```python
lead = client.beta.agents.create(
    name="Contract analyst",
    model="claude-opus-5-6",
    system="When given hundreds of documents to review, start a workflow run.",
    multiagent={"type": "multiagent_20261001",
                "workflows": {"type": "enabled"}},
)
```